# Reference note: authorship, copyright and license

This note records who stands behind the Claude Academy course AI Fluency for pK-12 Train the Trainer and under what terms its materials are released.

| Item | Detail |
|---|---|
| Copyright year | 2026 |
| Copyright holders | Anthropic and the American Federation of Teachers |
| License | CC BY-NC-SA 4.0 |
| Underlying framework | AI Fluency Framework |
| Framework developers | Prof. Rick Dakan (Ringling College of Art and Design) and Prof. Joseph Feller (University College Cork) |

Two kinds of credit appear here, and they should be kept apart. Anthropic and the American Federation of Teachers hold the copyright in the course materials. Prof. Dakan and Prof. Feller are credited for developing the AI Fluency Framework on which the course is based. Naming the professors as the copyright holders, or naming the two organizations as the developers of the framework, would swap those roles.

These details are relevant to trainers because the kit is meant to travel. A trainer is expected to carry it back to their own building, adapt it to the room they will be teaching in, and lead colleagues through the 4D Framework in their own voice. The materials that the trainer takes and adapts are the ones released under CC BY-NC-SA 4.0.